**A customer wants to roll out our Claude connector to their whole staff without each employee clicking through a consent prompt. Possible?**

It is, through Enterprise Managed Auth. That flow lets your MCP (Model Context Protocol) server, the thing Claude users see as a connector, support auto-connect. With auto-connect, an organization can connect its users with no consent screen. Support for it is something you add on your side as the server's developer, following Anthropic's Enterprise Managed Auth guide. Don't confuse it with lazy authentication, a separate flow in which individual users use account-free tools first and sign in only when Claude reaches a tool that needs their account.